**I'm new to all this and the ai-governance-legal onboarding just told me Google Drive isn't connected. How do I fix that, and is it even worth the trouble?**

The example guidance in the plugin's cold-start-interview skill gives two routes. In Claude Cowork, go to Settings → Connectors → Add → Google Drive → sign in. In Claude Code, add the Drive MCP to your config or use `/mcp`.

The plugin works without Drive, because you can paste policies and assessments directly. What the connection adds is automation: the policy-monitor skill can crawl your AIA folder, meaning the folder of AI impact assessments, on its own. If you don't need that, pasting documents is a supported way to use the plugin.